**Passing policy-tier settings to the spawned CLI in memory**

An application that embeds the Claude Agent SDK for TypeScript may need to impose policy-level settings on the Claude Code CLI it launches, delivering them in memory. Release 0.2.118 made this possible. Such settings rank beneath the managed sources that an IT department controls, so IT-controlled policy keeps the higher priority. The option that carries them is `Options.managedSettings`.